**Platform Zero Data Retention terms** is the name of an agreement accepted in the Verification Portal. Accepting it is part of providing zero data retention (ZDR) for end customers on Claude Platform on AWS, and the same step applies on Claude Models on Google Cloud (Anthropic managed). If you offer end customers ZDR, also plan how to separate traffic with your Anthropic account team before you link anything.